A real-estate team is moving its listing assistant onto its own hardware. The product lead assumes they will have to build an admin screen to correct what the agent remembers about buyers, along with custom logging to see when it reads or changes those notes.

Neither is required with Claude Managed Agents (beta). When memory stores, the lasting memory files attached to a session, are used in a self-hosted sandbox, three things behave just as they do for cloud sessions: memory versions, redaction, and viewing or editing memories in the Claude Console. The lead can keep correcting a buyer's note in the Console.

For visibility, the session's event stream already carries the activity. The agent works on memories with its regular file tools, so its memory reads and writes show up in the stream as ordinary tool events.